**Q: Our lead wants to look at certain tool calls before they happen, say anything that writes files. Which Claude Managed Agents setting is that, and does it apply to our Slack connection too?**

The setting is the `always_ask` permission policy. In Claude Managed Agents it is meant for any tool whose calls a person has to review first, so put it on the specific tools your lead cares about, such as `write` and `edit` in `agent_toolset_20260401`. The rest of that toolset can use `permission_policy: {type: auto}` as its `default_config`, where the server runs safe calls, denies high-risk ones and pauses those it cannot judge.

Your Slack connection goes through an MCP server, and `mcp_toolset` already defaults to `always_ask`. The recommendation is to leave it at that default.